How do you test an MCP tunnel once its containers are up? For a Docker Compose deployment on Claude Platform, where MCP tunnels are in research preview, the end-to-end check is a call made from Anthropic's side to one of your upstream MCP servers, the servers listed under `routes` in the proxy config. If you deployed the sample server and your tunnel domain has the form `abcd1234.tunnel.anthropic.com`, the address becomes `https://echo.abcd1234.tunnel.anthropic.com/mcp`. The general pattern for the sample is `https://echo.<your-tunnel-domain>/mcp`.